**Clearing out a collection that came preloaded**

Lucía, a solo financial adviser, added Anthropic's Financial Services collection to Claude and uses nothing else. The general office collection that was there from the start only clutters her list, and she assumes it is permanent because she never added it.

These collections are plugin marketplaces, which offer Claude plugins: packages of skills, connectors and sub-agents. The preloaded one is the Knowledge Work marketplace, which is added by default. It can be removed in the same way as any other marketplace:

1. In Customize, find the marketplace in the Plugins section.
2. Click the menu button in the right corner and select "Remove."

Knowledge Work is also listed under Browse Anthropic sources, reached through "Add" and then "Add marketplace" on the Plugins page.